**Q: First protocol for me, so bear with me. I assumed the adverse events part of the NIH/FDA template in Anthropic's clinical-trial-protocol skill is only about harm to the people enrolled. Have I got that right?**

Not quite. The template in the anthropics/healthcare repository says Section 8.3 should also be tailored when a study involves risks to individuals other than research participants. Its examples include household or intimate contacts, communities, study clinicians, pharmacists and interventionists. A further trigger concerns reporting duties: tailor Section 8.3 when the study population or study design characteristics make it mandatory to report certain events, such as suspected child abuse or substance abuse.